Anthropic's "Cooking with Claude: Building an SRE Incident Response Agent" webinar presents an agent, built with Claude Managed Agents, that has full observability in the Console. Reading the full session trace there is one of the skills listed for viewers. The agent's job is incident response for SRE, which stands for site reliability engineering.